**Detecting a mid-run model switch in a Claude Code subagent**

A subagent can be resolved to one model and deliver its final response from another, for instance after a fallback during the run. Claude Code's telemetry exposes this on the `claude_code.subagent_completed` OpenTelemetry event. Whether several models handled the subagent's requests is shown by `model_swapped`. The model behind the last response is in `final_model`, and comparing it with the originally resolved one in `model` reveals the change.